**Noticing when Claude Code swaps in a newer model**

Anyone running Claude Code with `-p` (print mode) can look at stderr to learn that the model they asked for is deprecated or was moved automatically to a newer one. A model named in an agent's frontmatter is covered by the same notice. This warning about deprecated or auto-updated models came with version 2.1.183, published on June 19, 2026.